Anyone implementing pre-connection discovery for Model Context Protocol (MCP) servers should take binding requirements from the current MCP specification and its changelog, because the accepted design is frozen as a historical record that later protocol changes do not update. That record is the Extensions Track proposal created on 2026-01-21 and marked Final, numbered SEP-2127 and named "MCP Server Cards - HTTP Server Discovery".